Porting a service between languages can remove one authentication choice on Claude Models on Google Cloud (Anthropic managed): the Go SDK accepts no Google credentials object, which leaves an `oauth2.TokenSource` or Application Default Credentials. The remaining SDKs do take such an object when the client is created. Ruby calls the option `google_credentials`, PHP `googleCredentials`, Java `.googleCredentials()`, TypeScript `googleAuth`, Rust `.auth(credentials)`, and C# `GoogleCloudClientOptions.GoogleCredential`. The base name behind these variants is `credentials`.